Choosing what new sessions start with can be done from Claude Code's agent view as of version 2.1.299, which added the commands `/effort` and `/fast` there for that purpose. A user who prefers to select from a picker can type either command bare, with no argument. The same picker behavior in agent view applies to a bare `/model`.